"Continue" is too vague a reply when you want Claude Fable 5.2 to keep going. The same holds for "go" or a thumbs-up. Write an approval that states precisely what the model should do next. For a pending migration, the reply could be:

```text
Yes, run the migration on the staging database
```

This version identifies both the action, running the migration, and the place where it happens, the staging database.